A tooling engineer is trying to get a Claude Code `PreToolUse` hook to rewrite `tail` commands that Claude starts with the Monitor tool. He has tried three combinations of the `matcher` and the handler's `if` filter, and none changed the command. Each fails for its own reason.

With matcher `Bash|Monitor` (or none) and an `if` that names Bash, the hook gets the Monitor call's own input, but `allow` and `updatedInput` have no effect.

With a `Bash` matcher lacking Monitor and either `Bash(tail *)` or no `if`, the hook gets a Bash call, and again `allow` and `updatedInput` have no effect. Running on Monitor commands this way requires v2.1.314 or later.

With that same `Bash` matcher and an `if` naming Monitor, the hook doesn't run.

The working form pairs a matcher that includes Monitor, or no matcher, with `Monitor(tail *)` or no `if`. `PermissionRequest` hooks follow the same rules.